INC-2001, a fictional test fixture in Anthropic's On-Call Kit repository (anthropics/oncall-kit), depicts a silent failure in continuous integration (CI): tests get skipped, the CI run still passes, and no alert fires that the reporter can see. In the invented thread, Jordan Lee notices it after a pull request deliberately deleted a test and CI passed anyway. Priya Shah states the cause as "skip-filter config over-matched after lint rule change; executed-test count dropped." Once the filter change is reverted, the count recovers.